**`file_upload` in the browser use tool**

`file_upload` is a member of `browser_toolset_20260801`, the Claude API's browser use toolset, and it is disabled by default. It sets the files on a file-input element, which `target` identifies as a `RefTarget` (an element reference). Files come from `paths` on the filesystem of the executor (your code that runs the browser), from `document_ids` that your application has staged, or from both. At least one of the two is required. This `tools` entry enables the member:

```json
{
  "type": "browser_toolset_20260801",
  "configs": { "file_upload": { "enabled": true } }
}
```